**How to Shape a Brand's Translations with Reversia's Glossary**

Reversia is a Paris-based startup whose translation app, built on the Claude Platform, is fully native to Shopify; merchants manage everything from their existing admin. At the center of the product is the glossary, a set of rules that the merchant defines. Those rules are not applied as simple find-and-replace word matching. Reversia injects them directly into Claude's prompt context at the moment of translation. Claude Sonnet 4.6 was the primary translation model when Anthropic's case study on Reversia was written.

A merchant has three kinds of rule available.

1. **Force a term.** When a word must always be translated one way, the merchant fixes that translation. A rule can require that "vestiaire" always be rendered as "wardrobe" in English.
2. **Exclude a name.** Brand and product names can be left out of translation, so they stay unchanged across every language.
3. **Write a free-form instruction.** Guidance on tone, audience or local convention goes in natural language. Two examples are "Adapt shoe size conventions for the German market" and "Translate in a modern, accessible tone for urban 20–40 year-olds."

Reversia needed a model that could apply brand-specific rules about tone, audience and terminology without breaking the output, which goes beyond the word swapping a conventional engine can do. Co-founder Anatole Rozan described the aim this way: "The goal is that after six months on Reversia, the AI translates as if it were an internal team member who knows your brand inside out." He credited Claude's "ability to reason about context, not just words" with making that possible.